Expecting one line per model, a developer at a trivia-app studio sees the same model name repeated eight times in September's cost output and suspects duplicates.

The rows are distinct. This Python call to the beta Usage and Cost Analytics API splits September 2026 cost three ways:

```python
client = anthropic.Anthropic()

rows = client.beta.organization.analytics.cost.list(
    starting_at="2026-09-01T00:00:00Z",
    ending_at="2026-10-01T00:00:00Z",
    group_by=["model", "cost_type", "token_type"],
)

for row in rows:
    print(
        f"{row.group.model} {row.group.cost_type} {row.group.token_type}: {row.cost.amount}"
    )
```

Each model gets five `tokens` rows, one for every token type, plus one row each for `web_search`, `code_execution`, and `session_usage`. One row might show `group.model` `"claude-opus-5"`, `group.cost_type` `"tokens"`, and `group.token_type` `"cache_read_input_tokens"`. Its `row.cost.amount` is a decimal string in cents. Grouping by `model` alone gives the single line per model that the developer expected.